**Q: How long do Claude Tag network events stick around? Does deleting a session take them with it?**

It depends on your retention setting. Network events record outbound requests Claude makes through Agent Proxy or a self-hosted Agent Proxy. If your organization has a data retention period that applies to them, Anthropic deletes each event after that period or after 7 days, whichever is later. A shorter period therefore still leaves events for 7 days. Without such a period, Anthropic can keep them until your organization is deleted.

Deleting a session doesn't reliably remove its events. If you delete it through the Compliance API, available on the Enterprise plan when enabled, Anthropic can delete the events sooner. Other ways of deleting a session can leave them in place.